Most data problems in the claude-for-manufacturing plugin's consolidated dataset only degrade a skill's output, but two of them stop a total altogether. One block is scoped to a key: no total may include that key, and both of the rows involved are shown. The other is scoped to a record type: none of that type's quantities may be totaled. In the dataset contract, the key-level block is triggered by a `join_status` of `duplicate`, and the block on a whole record type by an `integrity_flags` entry of `mixed_sign`.